Hana has inherited a university's enrollment report from a colleague who left. The data-preparation steps in Power BI merge several tables, some date columns arrive as text, and she wants the steps reviewed before she trusts the totals.

Those steps are written in M, the language of Power Query, which prepares data for Power BI. The Power BI Skills - Automations.app plugin in the Claude marketplace includes a skill named power-bi-power-query for this kind of review. Per the listing, it is for reviewing Power Query M transformations, data types, joins, query folding, and data quality for Power BI. Hana's merged tables come under joins, her text dates under data types, and her doubt about the totals under data quality. Query folding, where transformation steps are pushed back to the data source, is also in scope. She gets the skill through the listing's "Add to Claude" link.